A tutoring app runs each lesson as an agent session. After a term ends, the developer finds that old lesson transcripts still exist and wonders where they live and what controls access to them.

Claude Managed Agents (beta) keeps session history on Anthropic's servers, outside the sandbox in which the agent's `bash` and file tools run. The history remains there until you delete the session.

Three things limit it:

- the API keys for the workspace,
- the Developer and Admin roles in the Claude Console,
- session deletion.

For the tutoring app, this gives a short list of work. Check who and what holds the workspace's API keys. Review which teammates have the Developer or Admin role in the Claude Console. Delete the sessions for lessons whose transcripts are no longer wanted, since they persist otherwise.